**Q: I keep forgetting edge cases when I try out my slash command's arguments. Is there a checklist of inputs I can just run through?**

The argument test matrix in the command-development skill's testing guide (plugin-dev plugin, Anthropic's claude-plugins-official repository) has six cases for a Claude Code slash command, written here with `/cmd` as the placeholder:

- No arguments, `/cmd`: expect graceful handling or a useful message.
- One argument, `/cmd arg1`: `$1` is substituted correctly.
- Two arguments, `/cmd arg1 arg2`: `$1` and `$2` are both substituted.
- Extra arguments, `/cmd a b c d`: all are captured, or extras are ignored appropriately.
- Special characters, `/cmd "arg with spaces"`: the quotes are handled correctly.
- An empty argument, `/cmd ""`: the empty string is handled.